On every platform that offers it, Claude Managed Agents carries the same release label. This pre-built agent harness from Anthropic, which runs Claude as an autonomous agent in managed infrastructure, is in beta for all models on the Claude API, Amazon Bedrock, Claude Platform on AWS, and Claude Models on Google Cloud (Anthropic managed). The shared status does not mean identical behavior: on the three platforms other than the Claude API, some features and session behavior differ from what the Claude API provides.